**`output_config` with a stop reason check in the Python SDK**

`output_config` carries the JSON schema for Claude API JSON outputs under `format`, with type `json_schema`. In Python, pair it with a test of `response.stop_reason`: parse the last text block only at `end_turn`, and treat every other value, such as `schema_enforcement_failed` on models later than Claude 5.5, as no usable output.

```python
client = anthropic.Anthropic()

response = client.messages.create(
    model="claude-opus-5-6",
    max_tokens=1024,
    messages=[{"role": "user", "content": "Extract the name: Maria Lopez asked for pricing."}],
    output_config={
        "format": {
            "type": "json_schema",
            "schema": {
                "type": "object",
                "properties": {"name": {"type": "string"}},
                "required": ["name"],
                "additionalProperties": False,
            },
        }
    },
)

if response.stop_reason == "end_turn":
    texts = [block.text for block in response.content if block.type == "text"]
    print(json.loads(texts[-1])["name"])
else:
    print(f"No usable output: {response.stop_reason}")
```